# Code review: updating a TypeScript MCP client for SEP-2106

**Change under review.** The pull request moves a TypeScript client for the Model Context Protocol (MCP) to types that follow SEP-2106, the Final proposal created on 2026-01-06 that aligns tool schemas with JSON Schema 2020-12. One line was left as it was:

```typescript
const temp = result.structuredContent?.temperature;
```

**Comment 1: this no longer type-checks.** The `structuredContent` field, which carries a tool's JSON result, was typed `{ [key: string]: unknown }` and is now `unknown`. Reading a property from `unknown` is a TypeScript error unless a narrowing guard comes first. SEP-2106 breaks typed source on purpose while leaving the wire format alone. Please replace the line with a guarded read:

```typescript
const sc = result.structuredContent;
if (sc && typeof sc === "object" && !Array.isArray(sc)) {
  const temp = (sc as Record<string, unknown>).temperature;
}
```

**Comment 2: do not treat non-objects as errors elsewhere.** The guard suits this one read, where an object is expected. To benefit from the proposal, the client as a whole should take any JSON value in `structuredContent`, including arrays like `[1, 2, 3]` and primitives like `true`. When the tool declares an `outputSchema`, the schema describing its result, the client should validate the value against it.

**Comment 3: on the author's question about older servers.** No special handling is needed. An updated client is fully compatible with updated servers and with servers that predate the proposal, because their object-only schemas remain valid. Installations still on the previous client version see no change when they talk to pre-SEP servers.

For requirements added after finalization, check the current MCP specification.